**Where fetched web content appears (Claude Messages API)**

Content retrieved by the `web_fetch` server tool is represented in the Claude Messages API as a `document` block. That document is wrapped in a `web_fetch_result` object, next to the `url` that was fetched and, optionally, an ISO 8601 time of retrieval in `retrieved_at`. When there is an error, a `web_fetch_tool_result_error` takes the object's place. Whichever one applies becomes the `content` of a `web_fetch_tool_result` block.

```json
{
  "type": "web_fetch_result",
  "url": "https://example.com/notes",
  "retrieved_at": "2025-01-15T10:30:00Z",
  "content": {
    "type": "document",
    "source": {"type": "text", "media_type": "text/plain", "data": "Notes"}
  }
}
```